Curious about the plumbing, a backend developer asks the admin how Claude signs in when it fetches a ticket for her. She pictured the Atlassian secret being placed inside the sandbox and wants to know if that's accurate.

With the Claude Tag **Jira & Confluence** connector, it works another way. A component called the Agent Proxy injects the Atlassian credential at the network boundary, outside the sandbox. The credential is the API token that the admin entered in the connect form, together with the dedicated Atlassian account's email address and the site's hostname, such as `your-domain.atlassian.net`. Claude sends the token only to that site. The connector calls the Jira and Confluence HTTP APIs, and each call lands under the dedicated account in Atlassian's audit log.